JAKALA, a Milan-based data and AI company, faced two external pressures before it adopted Claude, according to Anthropic's case study. Generative AI engines were displacing traditional search as the way customers find brands, and JAKALA's clients had no established way to measure brand visibility inside those engines. The economics of labor-intensive delivery were also tightening. Amedeo Guffanti, Global Managing Director of JAKALA's Activation Business Line, said that without a move to AI-augmented service, the company's ability to keep investing in higher-value work for clients would erode.